An event planner's wrap-up work has several stages: analyze the attendance numbers, build a report in the agency's format, then draft a note to leadership. She has separate instructions for each stage and asks whether she will have to switch between them by hand at every step.

With Agent Skills she does not. A skill is a reusable package of instructions and resources that Claude can apply, and Anthropic says skills can be combined for multi-step workflows. In its words, "Claude uses what's needed, when it's needed—no manual selection required."

The planner can therefore keep one skill for the data analysis, another for the report format and a third for leadership notes. According to Anthropic's description, Claude draws on each one at the point in the job where it is needed, without her picking them.